**Q: I modeled Claude Tag's precedence (channel, workspace, Slack defaults, wider) from API data, yet one domain entry wins where my model says it shouldn't. What am I missing?**

Check whether that entry has `read_only` set to `true`. In an environment that Anthropic hosts, Agent Proxy normally checks those levels in order and stops at the first with a match. A domain entry can, however, have its own priority, which changes its place in that order of precedence.

The Claude Tag API can't set a priority and doesn't show it, so your model can't read it from responses. An entry with its own priority is read-only: updating or deleting it returns `400` with `domain_read_only`. A condition or approval requirement also makes an entry read-only, so the flag alone doesn't prove a priority. The API is in beta for Claude Enterprise organizations only.